**Turning a YAML definition into a Claude Managed Agent**

Setting up the agent in the Eval-Driven Agent Development workshop (GitHub repository anthropics/cwc-workshops) leaves edits in two files. The agent's YAML file gains two keys at its top, `id` and `version`, and `src/create-slides.ts` receives updated values for `AGENT_ID` and `ENVIRONMENT_ID`. The `id` and `version` values come from the output of the creation step, in which the definition is piped to the `ant` CLI's create command:

```
ant beta:agents create < ./resources/agent.yaml
```